**Q: I looked at the data retention settings in our Claude Console organization to see how our Microsoft Foundry calls are handled. A teammate says that's the wrong place. Same company owns both, though?**

Your teammate is correct. The data retention settings of a Claude Console organization don't apply to calls made to Claude through Microsoft Foundry, and shared ownership doesn't change that. This includes every kind of zero data retention (ZDR) that the Console organization has.

Retention for Foundry calls is configured by Anthropic for each Azure subscription. To learn what applies to your Foundry traffic, ask your Anthropic account team or your Microsoft seller about the subscription in question.